# Decision guide: `WarmQuery` or `SpareProcess` in the TypeScript Agent SDK

The TypeScript Agent SDK offers two handles to a Claude Code process that has started before the prompt arrives. Each is good for one use, and each extends `AsyncDisposable`.

| | `WarmQuery` | `SpareProcess` |
| :- | :- | :- |
| Returned by | `startup()` | `prewarm()` |
| State | Subprocess spawned and initialized | Process started, not bound to a session |
| Call that starts the work | `query(prompt)` | `claim({ prompt, options })` |
| Other members | `close()` | `claimed`, `exited`, `close()` |

**Choose `WarmQuery` when the prompt is the only thing left to supply.** Its `query()` takes a `string` or an `AsyncIterable<SDKUserMessage>`, writes it straight to the ready process with no startup latency, and returns a `Query`. It can be called a single time per handle. If the prompt never comes, `close()` shuts the subprocess without sending anything, and `await using` can do the cleanup automatically.

**Choose `SpareProcess` when session details arrive together with the prompt.** `claim()` binds the spare to a session in `options.cwd`, which is required, sends the first message, and returns a `Query` synchronously, as `query()` does. A spare can be claimed once. Besides `cwd`, the claim's options can set:

* `additionalDirectories`, `model`, `permissionMode` and `maxThinkingTokens`
* a flag-settings overlay in `settings`
* `appendSystemPrompt`, `title` and `agents`
* per-session tokens in `env`

**Check maturity and version before choosing the spare.** `SpareProcess` is alpha and requires TypeScript Agent SDK v0.3.282 or later. Claude Code can also refuse a claim, so the application needs a path that starts the session with `query()` instead.